Thinking titles don't reduce what thinking costs. With `thinking.display` set to `"titles"` on a streamed Claude Messages API request, the client receives short status lines in place of the thinking summary, yet billing covers the full thinking tokens. The amount of title text that reaches the interface is therefore not the measure of the charge. The feature is in beta.